**Q: When is it safe to roll out a trimmed prompt or deferred tools? Can I swap them in on the next turn of a live chat?**

Make the change between conversations. Trimming the prompt, deferring tools and adding tools that return only the needed data all edit the `system` or `tools` fields of a Claude API request. A change to the tools, or an edit to anything already sent, can restart the prompt cache.

A cache read skips reprocessing the prompt's prefix and lowers time to first token, so a restart in the middle of a chat gives up that benefit on the content that has to be processed again. Keep the configuration steady for conversations already underway and start new ones on the leaner version. To add instructions mid-chat, use a mid-conversation system message instead of rewriting `system`.